Claude Docs lets a user share a document, such as a contract review, and edit it with a team directly in Claude. Other people cannot open a doc until it is shared. After Claude writes an NDA review as a doc, for example, the reviewing lawyer clicks Share and gives edit access to others, such as the deal owner.